SEP-2596, the Model Context Protocol (MCP) feature lifecycle and deprecation policy, traces its consensus to two meetings. The direction was agreed at the NYC maintainer meeting on March 31, 2026 and confirmed at the Core Maintainer meeting on April 1, 2026. The second meeting recorded the item as "formal versioning status and SDK deprecation cycle (direction agreed, mechanics TBD)."